**Design note: identity-provider tokens in front of Amazon Bedrock for Claude Desktop on 3P**

**Goal.** Staff use Claude Desktop on 3P on Bedrock and authenticate with the company's OpenID Connect (OIDC) identity provider.

**Credential.** We set `inferenceCredentialKind` to `external-idp` and describe the provider in `inferenceIdpOidc`, shown in the app as "Identity provider (OIDC)". The key needs version 2.7032.0 or later. The app sends each user's token as the Bearer credential.

**Why a proxy is required.** Amazon Bedrock does not accept that token. `inferenceBedrockBaseUrl` therefore points to a proxy of ours that checks it, and our models are also listed in `inferenceModels`. The proxy must verify the audience claim, `aud`, because a proxy that skips this accepts any token from our tenant.

**Locating the provider.** Our discovery document is at `https://idp.example.com/.well-known/openid-configuration`. The `issuer` attribute is that URL without `/.well-known/openid-configuration`. The document's own `issuer` value ends with a slash, so ours does too. The alternative is to omit `issuer` and set both HTTPS endpoints, `authorizationUrl` and `tokenUrl`.

```json
{
  "inferenceCredentialKind": "external-idp",
  "inferenceBedrockBaseUrl": "https://bedrock-proxy.example.com",
  "inferenceIdpOidc": {
    "clientId": "<client-id>",
    "issuer": "https://idp.example.com/"
  }
}
```

The model list is not shown in this fragment.

**Delivery.** `inferenceIdpOidc` is a consent-required key. An MDM profile, the local configuration file and the Enterprise Admin Console can each set it without user approval. A value from a bootstrap server waits for the user to approve it, except where machine-scoped device management set the server's address, and `trustBootstrapDelivery` can override that default. We chose the MDM profile so that no approval step is involved.